Picture a vaulted API key in Claude Managed Agents that is allowed for several hosts and substituted only in headers. That header-only choice holds for all of those hosts at once, because the request-part setting spans the whole allowed list. Destination and placement are controlled independently on an `environment_variable` credential. Which hosts a secret-substituted request may target is the job of `networking.allowed_hosts`. Which parts of the request get the secret is the job of `injection_location`, an object with two booleans, `header` and `body`.